**Zoom Windows Meeting SDK: teardown is only for the error paths, right?**

No. The example in the Zoom plugin's Windows Meeting SDK guide runs its `Cleanup()` function on a normal exit too. In `main()`, it is called when `AuthenticateSDK` fails, when `WaitForAuthentication` fails, and once more before the successful `return 0`.

```cpp
void Cleanup() {
    if (g_authService) {
        DestroyAuthService(g_authService);
        g_authService = nullptr;
    }
    CleanUPSDK();
}
```

Here `g_authService` is the global `IAuthService*`. The function destroys the auth service only if it exists, resets the pointer to `nullptr`, and then calls `CleanUPSDK()` as the last step.